**Is the "Notes for professor" part of the `/semester-handoff` cohort summary just a place to flag students who struggled?**

That is only one of its three uses. In the legal-clinic plugin of Anthropic's claude-for-legal repository, the template asks for:

- Cases that raised concern about student performance, flagged for closer supervision.
- Cases where the outgoing student is willing to stay on consult, for example a graduating 3L who wants to mentor the 2L taking over.
- Patterns across the handoffs.

The template's sample pattern reads: "three of six cases have active deadlines in first 14 days; consider front-loading ramp exercises on those practice areas". The `/ramp` skill is the one that onboards the new cohort.